**Network team wants specifics for an MCP tunnel. What topics?**

*Claude Enterprise. Filing a ticket, need the headings.*

Give them three: hostnames, ports, and forward proxy settings. Those are what the network requirements for a Claude Enterprise MCP tunnel cover, and the Network requirements reference holds the values.

If the MCP server uses OAuth, add two sign-in points to the ticket. Members' browsers call the authorization endpoint, so it must be public or on a corporate network that their devices are on. Claude calls the metadata, the token endpoint and any dynamic client registration endpoint, and each of those must be public or on a tunnel hostname. With default metadata discovery, sign-in fails if a public authorization server's source-IP allowlist blocks Anthropic's outbound IP addresses.